**My hook in the Claude Agent SDK only changes one argument, but the tool result says it `returned updatedInput that failed schema validation`. Isn't `updatedInput` merged into the original arguments?**

It isn't merged. `updatedInput`, the field a hook returns to modify a tool call's input, replaces the whole input. Any field you leave out is therefore missing from what the tool receives. Build `updatedInput` from the unchanged `tool_input` fields plus the one you want to alter.

A tool result saying that a hook `returned updatedInput that the tool refused` points to the same place. With either message, the thing to fix is the `updatedInput` of that hook.